# Auditing a model inventory for Claude OpenTelemetry coverage

An engineering lead wants traces for four services and has no time budgeted for code changes. OpenTelemetry export fits: the Claude API can emit a span (a trace record) per model request and per tool use that it runs, for Messages API requests and Managed Agents sessions, with no edits to the application. The audit compares each service's model and platform against what the feature supports.

**Supported models, by family**

- Opus: `claude-opus-5-6`, `claude-opus-5-5`, `claude-opus-5`, `claude-opus-4-8`, `claude-opus-4-7`, `claude-opus-4-6`, `claude-opus-4-5-20251101`
- Sonnet: `claude-sonnet-5-6`, `claude-sonnet-5-5`, `claude-sonnet-5`, `claude-sonnet-4-6`
- Haiku: `claude-haiku-5-5`, `claude-haiku-4-5-20251001`
- Fable: `claude-fable-5-2`, `claude-fable-5-1`, `claude-fable-5`
- Mythos: `claude-mythos-5-2`, `claude-mythos-5-1`, `claude-mythos-5`, `claude-mythos-preview`

**Supported platforms**

The status is stable on the Claude API, on Claude Platform on AWS, and on Claude Models on Google Cloud (Anthropic managed).

**Audit result**

| Service | Model | Platform | Supported |
| --- | --- | --- | --- |
| Ticket triage | `claude-haiku-4-5-20251001` | Claude API | Yes |
| Coding agent | `claude-opus-5-6` | Claude API | Yes |
| Report writer | `claude-sonnet-4-6` | Claude Platform on AWS | Yes |
| Search assistant | `claude-sonnet-5-5` | Claude Models on Google Cloud (Anthropic managed) | Yes |

**Notes for setup**

Spans arrive only after someone adds a destination, the setting that points the API at an observability platform's endpoint. For the report writer on Claude Platform on AWS, signing in to the Console to do that goes through the AWS Console. The traces land at a third-party platform of the organization's choosing, which keeps them outside Anthropic under its own retention and access controls.